Two IDs are involved when a customer sets up their own Amazon S3 bucket for a platform that uses Enterprise Frontier Safeguards (EFS): the organization ID of the platform and the user profile ID of the customer. Neither one has to be added to the setup commands by hand, provided the commands come from the right place. Both values are already present in the commands that the **Connect storage** dialog box gives in its Create in AWS step.